Asking has to come before creating in two situations when you offer Enterprise Frontier Safeguards (EFS) on Claude Models on Google Cloud (Anthropic managed) or Claude Platform on AWS. In the first, you consult your Anthropic account team ahead of making any user profiles; this applies when a single user profile will serve the entire application. In the second, you collect the steps from the team while the customer has built nothing yet; this applies when the customer brings its own bucket and key.